**Where to find guidance on building or updating a skill**

Someone who wants to give Claude specialized knowledge, a workflow or a tool integration can package it as a skill, either by writing a new one or by revising one that already exists. Both jobs are covered by a guide called skill-creator. The plugin-dev plugin for Claude Code preserves that guide's original text among the references of its skill-development skill, in the anthropics/claude-plugins-official repository on GitHub, at this path:

```
plugins/plugin-dev/skills/skill-development/references/skill-creator-original.md
```